No more than 3–5 meetings and deadlines make it into the calendar portion of a Business Pulse report, and entries that are only internal calendar noise are left out. The rule is written beneath the bullets as a placeholder note:

```markdown
{{3–5 items max. Omit internal-only calendar noise.}}
```

That short list carries the heading "This Week" in the output template of the business-pulse skill, which Anthropic includes in its Small Business plugin.